etoro, the multi-asset social trading and investing platform, had delivered more than 450 features and 6,000 major code changes since February, according to Anthropic's etoro case study. The case study covers the company's 2026 work with Claude, a year in which etoro rebuilt its mobile app and built etoro Edge, a desktop platform for active traders.